**Q: I've practiced long enough to distrust machine-written cites. I take it the authorities in a product-legal launch review memo still need checking before I rely on them?**

Yes, and the memo says so itself. The default template in the launch-review skill of Anthropic's claude-for-legal repository ends with a "Citation check" notice warning that any cases, statutes, regulations or enforcement actions cited were generated by an AI model and have not been verified against a primary source. Before relying on one in a launch decision, you are told to check it in a legal research tool (Westlaw, CourtListener or your firm's research platform) for accuracy, good law status and current enforcement posture. Each citation carries a tag showing where it came from, such as `[Westlaw]` or `[web search — verify]`. Check the `verify` tags first, since they carry higher fabrication risk.